**Choosing an event type for an Email Agent Demo listener**

The listener-creator skill in Anthropic's Email Agent Demo turns a user's request into a listener, a TypeScript file that runs when an email event occurs. The skill fits requests for notifications about specific emails, automatic handling of mail, pattern monitoring, scheduled actions and custom email workflows. It has Claude begin by extracting the event type, the filter conditions, the actions and the priority from what the user said. The event type answers the question of what triggers the listener, and six are available.

| If the listener should run when... | Use |
|---|---|
| a new email arrives | `email_received` (the most common) |
| the user sends an email | `email_sent` |
| an email is starred | `email_starred` |
| an email is archived | `email_archived` |
| a label is added to an email | `email_labeled` |
| a set time comes (cron) | `scheduled_time`, which requires scheduler setup |

Once the trigger is settled, the other three items narrow the design. Filter conditions can rest on the sender, on subject keywords or on time. Actions include notifying, archiving, starring, marking as read and adding a label. Priority is high, normal or low.

A request for a "daily email summary at 9am" is time-based, so it points to `scheduled_time` and depends on the scheduler being set up. Watching for package tracking emails concerns arriving mail, which points to `email_received`. File names are kebab-case and reflect the purpose, so these two listeners would suit the skill's example names `daily-summary.ts` and `package-tracking.ts`.